**Q: We're a US shop, so I figured the Business Pulse report from Anthropic's Small Business plugin would just print amounts with a dollar sign. Doesn't it?**

It shouldn't. The business-pulse output template tells Claude never to emit a bare `$` or any other bare currency symbol, and it makes no exception for US businesses. Every amount starts with the business's ISO currency code, such as `AUD`, `GBP` or `USD`, taken from the `## Business context` block, and the figure comes after it. Thousands are shortened like `AUD 43k` and millions like `GBP 1.2m`, without unnecessary decimals. A US cash balance therefore reads like the template's own example, "USD 84k".